**Claude Platform on AWS says "all models" for memory stores, so any session of mine can attach one, right?**

Not any session. "All models" describes model coverage: Claude Platform on AWS offers Managed Agents memory stores, in beta, for every model. The restriction comes from the environment. A session that runs on a self-hosted environment can't attach a memory store on Claude Platform on AWS, whichever model it uses.

A Managed Agents session begins with a fresh context by default, and a memory store is what carries information such as prior mistakes or domain context into later sessions. Check each session's environment type before designing around that. For the memory store calls themselves, send `agent-memory-2026-07-22`, since pairing it with `managed-agents-2026-04-01` on such a call produces a 400 error.